# How to turn ultracode on and off in Claude Code

Ultracode is a Claude Code mode in which Claude plans a workflow for each substantive task without waiting for you to request one. Two conditions must hold for that planning to happen: dynamic workflows are enabled for you, and your model supports `xhigh` effort.

**Start every session with it.** Add the Boolean key to any settings file (User, Project, Local, or Managed). The key is unset by default, which leaves ultracode off.

```json
{
  "ultracode": true
}
```

You have to make this edit yourself, because Claude Code reads the key but never writes it.

**Use it for one session.** Run `/effort ultracode` to turn it on for the current session only. Alternatively, launch with the `--effort ultracode` flag, which also lasts one session and runs it at `xhigh` effort.

**Skip it for one session.** When the key is `true`, run `/effort ultracode off`. This form requires Claude Code v2.1.284 or later.

**Set it from the Agent SDK.** An `apply_flag_settings` control request accepts the `ultracode` key too.

**Know which effort level you get.** The answer depends on the version:

- From v2.1.284 on, the key leaves the session's effort level alone. The level comes from `effortLevel`, `modelSettings`, and the other effort sources. An effort cap such as `maxEffortLevel` lowers the level, and ultracode stays on.
- Before v2.1.284, `ultracode: true` ran the session at `xhigh` effort, and a cap below `xhigh` kept ultracode off.